**Agents in the Code Modernization plugin**

An agent, as the Code Modernization plugin uses the word, is a separate Claude worker that does one job and reports back. Reading one module is such a job, and so is checking one rule. The plugin's steps run as agents, and the heavy steps launch many at the same time. `extract-rules` is the heaviest: it started 50 to 200 agents in the plugin's test runs. Every step that fans out states how many agents it will start, and `extract-rules` asks before a big run.